**A paused tool call when nobody is watching the Managed Agents run**

An unattended Claude Managed Agents job can still hit a tool call that waits for a decision, shown by `evaluated_permission == "ask"`. With no person present, the answer should be `"deny"`, and a client should never allow every paused call. When someone is available, the developer's own logic can ask them or apply a rule. Whichever way it goes, the Python SDK delivers the verdict as a `user.tool_confirmation` event that points at the paused event's ID:

```python
client.beta.sessions.events.send(
    session_id=session.id,
    events=[{"type": "user.tool_confirmation", "tool_use_id": event.id, "result": "deny"}],
)
```